# Troubleshooting: the same prompt shows different token counts on different Claude models

**Symptom.** You are running a model comparison on the Claude Messages API. The same report goes through the same prompt on Claude Haiku 4.5, Claude Sonnet 5, and Claude Opus 5, yet the token counts for Sonnet 5 and Opus 5 come back higher than those for Haiku 4.5.

**First check.** Confirm that the runs really are alike. In an eval, which is a set of test cases scored against expected answers, every model should run on the same cases with the same prompt so that nothing but the model changes. If the prompt or the case set was edited between runs, the comparison no longer isolates the model.

**Cause when the inputs are identical.** A token is a piece of the text that models process, and the tokenizer is the part of a model that splits text into tokens. Claude models do not all share one tokenizer, so identical text can yield different counts.

| Model | Tokenizer |
|---|---|
| Claude Haiku 4.5 | Previous tokenizer |
| Claude Sonnet 5 | Newer tokenizer |
| Claude Opus 5 | Newer tokenizer |

The newer tokenizer produces approximately 30% more tokens for the same text than the previous one. Higher counts on Sonnet 5 and Opus 5 are therefore expected.

**What to do.** When working out what a call costs, take `input_tokens` and `output_tokens` from the `usage` block of each model's own responses. Do not estimate tokens from the length of your text, and do not carry counts measured on Haiku 4.5 over to Sonnet 5 or Opus 5.